# Handoff note: the key behind our Compliance API chat export

You are inheriting a job that reads claude.ai chats through the Compliance API, so here is what to know about its access.

The job works because we are a Claude Enterprise organization. The endpoints that retrieve and delete claude.ai chat content, file uploads, projects and project attachments are available to no other kind of organization. They support eDiscovery (electronic discovery) exports, data loss prevention (DLP) enforcement and responses to account deletion. If someone asks for sessions from apps such as Cowork or Claude Code, point them to session transcript retrieval, because these endpoints do not cover those transcripts.

The secret in `ANTHROPIC_COMPLIANCE_ACCESS_KEY` is a Compliance Access Key. It was created in claude.ai and starts with `sk-ant-api01-`. Do not swap in an Admin API key (prefix `sk-ant-admin01-`): the chat, file, project and attachment endpoints answer such a key with 403 Forbidden, and the two scopes they use are granted only on Compliance Access Keys.

Our key holds `read:compliance_user_data` alone, which is enough for a job that only retrieves. A job that calls the delete endpoints needs `delete:compliance_user_data` as well as the read scope.

To confirm that the key works, run the request below. The key travels in `x-api-key`, next to `anthropic-version: 2026-10-21`, and `curl -G` turns each `--data-urlencode` value into a query parameter.

```bash
curl --fail-with-body -sS -G \
  "https://api.anthropic.com/v1/compliance/apps/chats" \
  -H "x-api-key: $ANTHROPIC_COMPLIANCE_ACCESS_KEY" \
  -H "anthropic-version: 2026-10-21" \
  --data-urlencode "order_by=updated_at" \
  --data-urlencode "updated_at.gte=2025-06-01T00:00:00Z" \
  --data-urlencode "limit=100"
```

It lists chats across the organization that were updated since June 1, 2025, sorted by update time.